**Q: We set `CLAUDE_CODE_AUTO_MODE_SERVER` to `0` so that Code sessions in Claude Desktop on 3P don't send session details to our provider. That keeps working indefinitely, doesn't it?**

It doesn't. After Claude Code's built-in safety check ends on February 16, 2027, at 10 AM Pacific Time (18:00 UTC), sessions ask the provider for the Auto mode review even when `CLAUDE_CODE_AUTO_MODE_SERVER` is `0`. Each request that asks for the review describes the session, including details such as folder paths and a user name.

If you depend on that variable to stop Code sessions from sending those details, turn off **Allow Auto mode** (`autoModeEnabled`) before the check ends.